**Checking for MCP events without invoking the model**

An empty poll result does not invoke the LLM in the Model Context Protocol (MCP) Events extension (SEP-3415, Final, created 2026-10-05). The client SDK runs the polling loop itself as a protocol operation, not as a tool call, and brings in the LLM only if `events[]` contains something. Each response also carries `cursor`, `truncated`, `hasMore` and `nextPollMs`, the last being the server's recommended interval:

```jsonc
"cursor": "historyId_99842",
"truncated": false,
"hasMore": false,
"nextPollMs": 30000,
```

The SDK sends `name`, `arguments` and `cursor` each time, using the method `events/poll`.